Tagging an agent with labels such as a team or a project name leaves room for 16 key-value pairs in the Claude Managed Agents beta. A key can be 64 characters long and a value 512, and the pairs live in `metadata`. The agent's arrays have separate ceilings: 500 is the maximum for `skills`, 256 for `tools` and 20 for `mcp_servers`, where every server needs a unique name.